The S&P Global plugin is a partner-built plugin in Anthropic's anthropics/financial-services GitHub repository. It brings S&P Global financial data and analytics into AI workflows through pre-built skills. Its README, under the heading "What Comes Next", says that the plugin's makers are actively building additional skills and plugins across a range of financial workflows. The makers add that they want to hear from users about what would be most useful to them.